**Qualia Connect and its plugin for Claude**

Qualia Connect is described in its Claude marketplace listing as the place where real estate agents, lenders and other parties to a closing work with their title company. The listing, which presents the Qualia Connect plugin, carries the tagline "Your closings, in conversation."

The plugin links an assistant to the user's own Qualia Connect account. Its work centers on the order, and the listing describes two kinds of activity that become possible once the link is made.

The first kind is looking things up. A user can see which orders need attention. For any one order, the user can check its status, its tasks and its messages. The documents that the title company shared can be read through the assistant as well.

The second kind is sending something out. A user can message the people on an order, and can place a new title order with a title company that the user works with. For these actions the listing states a condition: messages and orders are shown to the user in full, and they are sent only after the user confirms.

A real estate agent, for example, could ask which orders need attention, check the tasks on one of them, and then write to the people on that order. The agent would see the complete message first, and it would go out only once the agent confirmed it.